An agent that drafts email should hold email permissions and have no access to the finance department's file share. Anthropic uses that case to show the minimum standard for AI agent permissions: give each agent a role that matches its function, grant the role only the permissions it needs, and block everything not explicitly granted. This model is role-based access control (RBAC) with deny-by-default, the Foundation-tier permission model in Anthropic's guide "Zero Trust for AI agents", which regards it as a place to start and not an end state.